**What does "Active (legacy)" mean next to Claude Opus 4.7? Sounds contradictory.**

Both words apply at once. "Active" tells you that Claude Opus 4.7 can still be called, and "legacy" tells you that it is no longer the current Opus model, a role now held by Claude Opus 5.6.

Two dates go with that status. Anthropic released Claude Opus 4.7 on April 16, 2026, and its retirement is set for not sooner than April 16, 2027, one year after release. Read the second date as a floor: the model will not be retired before that day, but the day itself is not an announced shutdown date. For lifecycle status and retirement commitments across all Claude models, check Anthropic's model deprecations page.